**Our internal tool already messages people when their usage request is approved, and they're getting an email from Anthropic too. How do I approve from Python without the second notice?**

Add `suppress_notification=True` to the approve call. Anthropic emails the member by default when their spend limit increase request is approved, and that flag turns the email off. Here is the Python SDK pattern for the Spend Limits API:

```python
client = anthropic.Anthropic()

increase_request = client.beta.organization.spend_limits.increase_requests.approve(
    "slir_01AbCdEfGhIjKlMnOpQrSt", amount="75000", suppress_notification=True
)

print(f"status: {increase_request.status}")
```

The first argument is the request ID. `amount` is the member's new limit in minor units of the billing currency, so `"75000"` equals $750.00 USD. This works for Claude Enterprise organizations with an Enterprise Admin API key holding `write:spend_limits`.